**Showing where each citation came from**

Readers of a feature risk assessment can tell the origin of a citation from its tag. Something the feature team supplied is marked `[user provided]`. A citation recalled from training data gets `[model knowledge — verify]`, and one found by web search gets `[web search — verify]`. Citations retrieved through a legal research connector carry `[Westlaw]`, `[CourtListener]`, `[regulator site]` or the MCP tool's name. Claude is told to apply these tags to all citations in the Regulatory landscape and Precedent parts by feature-risk-assessment, a skill in the product-legal plugin of Anthropic's claude-for-legal repository.